**Decision guide: context editing, compaction or memory for a long-running Claude API agent**

Long-running agents on the Claude API have three patterns for managing context. Each question below points to one of them.

**Is the transcript filling with material that no longer matters?** Old tool results and completed thinking go stale over many turns. Context editing clears tool results and thinking blocks according to thresholds that you configure. Nothing is summarized; the stale parts are removed and the transcript stays lean.

**Is the conversation likely to reach or pass the context window limit?** Choose compaction. The earlier part of the conversation is summarized on the server, and the summary is held in a compaction block.

**Does the agent need something from this session in a later one?** That calls for memory. Claude reads and writes files in a memory directory, and what it stores there is still available after the process restarts.

Scope is the main dividing line. Context editing and compaction both act inside a single session: the first prunes, and the second summarizes as the limit approaches. Memory is the pattern that carries state from one session to the next.

| Pattern | Scope | Action |
| --- | --- | --- |
| Context editing | Within a session | Clears old tool results and thinking blocks |
| Compaction | Within a session | Summarizes earlier context server-side |
| Memory | Across sessions | Reads and writes files in a directory |

More than one answer can be yes. The patterns are not exclusive, and many long-running agents use all three together.